**We're only planning to express in E. coli, so Binder Gauntlet will leave glycosylation motifs out of the liability report, correct?**

No, they are still reported. The developability reference of Anthropic's Binder Gauntlet skill lists the N-glycosylation sequon N-X-[S/T], where X is any residue except P, and says that it only matters if the protein is ever expressed in eukaryotic hosts but should be reported anyway. The same liability table lists D-P as an acid-labile bond that cleaves at low pH. For oxidation it lists M and W, and also exposed H and C, when the side chain's relative solvent-accessible surface area (SASA) is above about 20%. A buried Met is treated as low risk.